`subagents` and `workflows` are the two parts of the optional `multiagent` object that Claude Managed Agents accepts in `agents.create()`. The object's `type` is `multiagent_20261001`. Under `subagents`, `predefined_agents` holds the roster of agents that this agent may delegate to. Under `workflows`, the setting governs dynamic workflows, which stay on unless disabled and need a line added to the system prompt for runs.

```ts
multiagent: {
  type: "multiagent_20261001",
  subagents: { type: "enabled", predefined_agents: [/* roster */] },
  workflows: { type: "enabled" },
}
```